# Three sign-in errors compared: a custom Entra app for the Claude Office add-in

The `claude-for-msft-365-install` plugin, in Anthropic's `anthropics/financial-services` repository, helps admins configure the Claude Office add-in to call their own cloud. Some configurations require an Entra (Azure AD) app registered in the organization's own tenant. The plugin's Entra app guide describes three errors, and each points to a different part of that registration.

| Error | Meaning | Part to inspect |
|---|---|---|
| `AADSTS50011` | Redirect URI mismatch | Redirect URIs and their platform |
| `AADSTS65001` | Consent required | Admin consent |
| `Tag: 9n156` (Outlook for Mac) | The host's auth broker can't complete | Almost always the cloud where the app is registered |

`AADSTS50011` has two possible causes. Either one of the two required redirect URIs is absent, or it was entered under the wrong platform. Both of these belong under the Single-page application (SPA) platform:

```
brk-multihub://pivot.claude.ai
https://pivot.claude.ai/msal-redirect.html
```

`AADSTS65001` also has two causes. Nobody clicked *Grant admin consent*, or a permission was added to the app after consent had been given. The second case calls for granting admin consent again.

`Tag: 9n156` usually concerns location rather than a single setting. The guide says it is almost always an account in a sovereign cloud, meaning a Microsoft national cloud such as GCC High or DoD, reaching an app that was registered in the commercial cloud. Apps don't replicate across Microsoft national clouds, so the fix is to register the app in `portal.azure.us` and set the `graph_cloud` key in the add-in manifest.